**I'm new to this. Can I treat a Claude thinking block as a portable piece of data and reuse it wherever I like?**

Not on models with preserved thinking, such as Claude Fable 5.2 or Claude Sonnet 5.6. Preserved thinking determines which returned thinking blocks Claude can use, and on these models a block is tied to three things:

1. **What preceded it.** That means `system`, `tools` and every earlier message in the conversation.
2. **The model.** Each model reads only some other models' thinking blocks.
3. **The account.** This tie applies to blocks from some models, not all.

Editing the preceding content can get a 400 error from the Claude API. A block that the model or account can't use is dropped without failing the request.